**If we hit Canva's quota halfway through a campaign, Claude just keeps retrying until it clears, doesn't it?**

No. Looping on retries is the behavior that the canva-creator skill in Anthropic's small-business plugin shows as its bad example: a `RATE_LIMIT_EXCEEDED` error arrives, the run loops on retry, and the owner is blocked. If the quota is hit despite budgeting and pacing, the skill tells Claude to stop, show the progress made so far, and put the decision to the owner. The owner is offered three choices: drop to single candidates (one design option per calendar row), pause for an hour, or move on to writing captions with the designs that are already done.